When a Claude Managed Agents session is paused at its budget (`budget_reached`) or waiting on the client (`stop_reason: requires_action`), it does not accept events that begin new work, apart from the `user.message` that async tools usually allow while waiting on the client. What it does accept is a confirmation, result or interrupt for work under way: `user.tool_confirmation`, `user.tool_result`, `user.custom_tool_result` or `user.interrupt`. These four are known as settle events.